# Code review: a subagent ported from TypeScript to the Python Claude Agent SDK

The pull request moves a `log-analyst` subagent (a separate agent instance that the main agent delegates to) into Python. The submitted `AgentDefinition` reads:

```python
AgentDefinition(
    description="Analyzes application logs.",
    prompt="You find root causes in log files.",
    disallowed_tools=["mcp__*"],
    autoCompactWindow=120000,
    omitClaudeMd=True,
    initialPrompt="Start with the newest log file.",
)
```

**Comment 1: spelling.** Multi-word `AgentDefinition` fields in the Python SDK stay in camelCase so that they match the wire format. Write `disallowedTools` here, and likewise `mcpServers`, even though Python code normally uses snake_case. The value is fine: `disallowedTools` removes tools from the agent's set, and `mcp__*` removes every MCP tool from any server. To drop a single server, use `mcp__server` or `mcp__server__*` with that server's name.

**Comment 2: `autoCompactWindow`.** The Python `AgentDefinition` has no such field. It exists in TypeScript Agent SDK v0.3.296 or later, where it lowers the auto-compact window of an agent running as a subagent to a token count of `100000` or more.

**Comment 3: `omitClaudeMd`.** Python lacks this one as well. In TypeScript Agent SDK v0.3.271 or later, it keeps the user, project and local CLAUDE.md files out of the initial context. Managed policy files load regardless, and the field is ignored for a main thread agent.

**Comment 4: `initialPrompt`.** This text is auto-submitted as the first user turn only when the agent runs as the main thread agent. Since `log-analyst` is invoked as a subagent, the field is ignored, so the instruction belongs in `prompt`.

Suggested version:

```python
AgentDefinition(
    description="Analyzes application logs.",
    prompt="You find root causes in log files. Start with the newest log file.",
    disallowedTools=["mcp__*"],
)
```